**Claude Science: where it lives now**

Claude Science has moved into Claude. The standalone Claude Science desktop app has closed, and Claude Science is now something you turn on inside Claude itself, where it takes the form of a set of plugins. Anyone who worked in the old desktop app can add that work to Claude at claude.ai/move-claude-science. A migration FAQ is also available for former users of the app.